Jun runs a playful, informal toy shop and worries that a job ad drafted by Claude will read like it came from a bank. Anthropic's Small Business plugin handles this in the job-post-builder skill, whose Job Post Structure Guide lists tone among its writing principles. The rule is to match the company's voice, and the guide's reasoning is that "A startup sounds different from a regulated enterprise." It gives Claude two ways to find the right voice: ask the user if unsure, or infer the tone from any existing materials it has found. For Jun, that means Claude either takes its cue from the shop's existing writing, if it has found some, or asks Jun how the business should sound.